The `oncall-setup` skill in Anthropic's oncall-kit repository describes how Claude replays each held-out incident, meaning a resolved incident kept out of playbook mining, during Phase 3 (Validate). Claude takes only the triggering alert or first message, runs the kit's `triage` skill read-only as if the incident were live, and produces the diagnosis it would have posted. For long-running holdouts it also writes the >30-minute update, which is graded against the story-so-far spec in triage step 6a and not just as a diagnosis.